**Pending status caused by a mismatched TXT value**

The Pending status in Claude domain verification for single sign-on (SSO) persists whenever the published TXT value differs from the expected one. The check is case-sensitive and requires the full string, including the `anthropic-domain-verification-…=` prefix, so a single character difference keeps the domain Pending. Removing and re-adding the domain after publishing the record also causes a mismatch, because each re-add generates a new value, and the DNS record must be updated with it. If the record is correct and propagated but the status remains Pending, contact Support.